Traffic leaving your network is what makes a private Model Context Protocol (MCP) server usable from claude.ai through a tunnel. Software on your side connects out to Anthropic and stays connected, so it needs permission to make outbound connections. That path to Anthropic may pass through an HTTP forward proxy. The software with these network properties is the Claude Enterprise MCP tunnel stack.